Does advice from a second model pay for itself by making the working model cheaper? In one configuration on Anthropic's internal agentic-coding benchmark it did not. Consultations cost $1.55 USD per attempt, and the working model's own cost moved only from $1.38 USD (alone, at `high` effort) to $1.36 USD (advised). The working model, or executor, was Claude Opus 5.5, and its advisor was Claude Fable 5.1.